**I've seen the hana-cli project before. Is the SAP HANA CLI plugin for Claude Code a separate codebase written from scratch?**

No, it builds on that project. The SAP HANA CLI plugin in the Claude marketplace wraps the open-source hana-cli project and exposes its tooling to Claude Code through the Model Context Protocol (MCP). According to the plugin's marketplace listing, wrapping hana-cli gives your AI assistant "full access to database administration and development commands without leaving the conversation." In practice that means SAP HANA administration and development tasks are requested in the Claude Code chat itself. The connection to the underlying project also shows in setup, where `npx hana-cli connect` is the interactive way to configure database credentials.